**Q: My guess is that the Superdesign plugin for Claude hands back one finished design and that's the end of it. Is that how it works?**

No. Superdesign's listing in the Claude marketplace describes a process built around drafts. It says the plugin "Uses approved slide outlines, project context, and branchable drafts you refine." Those are three separate inputs or working pieces. Slide outlines that have been approved are one, the context of the project is another, and the third is drafts that can be branched and that the user goes on refining. So the user is expected to keep shaping the frontend UI, presentation or marketing graphic on the Superdesign canvas after the first draft appears.